**Our domain is public, but it resolves to an internal address and the gateway redirects some paths. Will an Anthropic organization webhook tolerate that?**

Either condition gets the endpoint disabled. In the organization webhooks beta on the Claude API, Anthropic disables an endpoint in three cases:

- It answers with a redirect (`3xx`).
- Its URL resolves to a non-public IP address.
- Its deliveries keep failing.

You get no notification. Anthropic stays silent when it disables an endpoint, when it drops an event, and when it skips an event for a disabled endpoint, and skipped events aren't sent later. Register a URL that resolves publicly and returns `2xx` directly. Check the endpoint's `state` regularly; `disabled_reason` says why Anthropic disabled it, and an update with `"state": "enabled"` turns it back on.